A new hire installs Claude Code on her company laptop, and it refuses to start. She set up an API key for a side experiment weeks ago and can't remember where she put it.

The refusal comes from a conflict between two things. Her organization's managed settings require a sign-in, through `forceLoginMethod` or `forceLoginOrgUUID`, and an API key, token or `apiKeyHelper` is also configured. Claude Code refuses to start in that situation.

Version 2.1.284 (September 28, 2026) improved the refusal message. It names the credential in use, says where it is set, and explains how to remove it. She reads the message, removes the credential from the place it points to, and starts Claude Code again to sign in as her organization requires.